**Decision guide: picking a code execution tool version on the Claude API**

The Claude API's code execution tool runs Claude's Bash commands and file operations in a sandbox. All supported models accept each of its three current versions, `code_execution_20250825`, `code_execution_20260120` and `code_execution_20260521`, so the choice comes down to what the integration needs.

*Do you only need shell commands and file work?* `code_execution_20250825` covers Bash and file operations, and it behaves identically on every supported model.

*Do you need REPL state persistence, or programmatic tool calling (sandboxed code calling the request's other tools)?* Move to `code_execution_20260120` or later, since that is the version that introduced both.

*Is the model Claude Haiku 4.5?* The newer type strings will be accepted, but they gain you nothing there. Claude Haiku 4.5 lacks programmatic tool calling, and it lacks the REPL state persistence that relies on it, so `code_execution_20260120` and `code_execution_20260521` both behave as `code_execution_20250825` does.

*Are you pairing it with current web search or web fetch?* `web_search_20260209`, `web_fetch_20260209` and later versions of those tools require `code_execution_20260120` or later as their code execution version.

*Are you adopting a new model?* Recheck tool version support at that point. Compatibility between older tool versions and newer models is not guaranteed, so the general preference is the newest version that your integration supports.

*Are you still on `code_execution_20250522`?* That older version handles Python only. It is not one of the three current versions, and a migration path to the latest version exists for it.